A systems administrator at an architecture firm is copying the company proxy's address out of a colleague's script, where it reads `https://llm-gateway.example.corp/v1`. He is about to paste it unchanged into the desktop Claude app's settings.

He should trim it first. In Claude Desktop on third-party (3P), the **Gateway base URL** field takes the address of the self-hosted LLM gateway, the server that forwards the app's model requests, and it leaves out `/v1` at the end. The app adds `/v1/messages` itself. The correct entry is:

```
https://llm-gateway.example.corp
```

The field is in the **Gateway credentials** card. To reach it, he opens **Developer > Configure Third-Party Inference…** and sets **Inference provider** to **Gateway** in the **Connection** section. Clicking **Test connection** afterward sends a test request to the gateway.